An escape-room studio generates puzzles with Claude and prints a console line for every outgoing request. When a puzzle prompt is declined and automatically resent to a backup model, only one line appears. The Python developer suspects the resend never happened.

Registration order explains the missing line. Middleware in the Anthropic SDK is code that runs around each request, and the studio registered its logging middleware first and the built-in refusal-fallback middleware second. The refusal-fallback middleware reacts to `stop_reason: "refusal"` on `client.beta.messages` requests by sending the request again to a fallback model. That second request travels only through middleware registered after the refusal-fallback middleware, so it skips anything registered earlier.

To print a line for the resend, the developer moves the logger behind the refusal-fallback middleware in the `middleware=[...]` list given to the client. On streaming requests, a refusal can also come back with no resend at all.